After the moderation pipeline in Anthropic's claude-cookbooks repository has been tested against its labeled samples, the results are saved to a JSON file. The test is started with `python evaluation/run_eval.py` from the `capabilities/content_moderation/` directory and requires an `ANTHROPIC_API_KEY`. The place to look for what the run produced is `evaluation/results.json`.